**Q: It seems to me that the skill doing the improving in Warp's loop could mostly be reused from one agent to the next. Is that how Warp sees it?**

A: Yes. In Warp's self-improvement loop, the improver skill is the observer agent that turns human feedback into edits to a base skill, the file holding domain knowledge. The Warp team recommends putting extra effort into writing the improver, because improver skills are very reusable across different use cases, so the work pays off beyond the immediate agent loop. Founder Zach Lloyd attaches one condition: "Outside of the domain specific knowledge component, this is a fairly reusable mechanism—the improver skill for a code review agent is not that different from the improver skill for any other agent."